**`inferenceBedrockAwsDir`: rules for the folder's contents**

`inferenceBedrockAwsDir` names the folder of AWS config and credentials files for Claude Desktop on 3P (Claude Desktop on third-party inference), and it comes with three rules. The AWS files should be regular files, not links. They belong in a folder of their own. Any `credential_process` program should be kept in a location where the user cannot write. Since the Bedrock Mantle provider ignores `inferenceBedrockAwsDir`, these rules matter only where the key is in effect.